**Decision guide: can a shop use `design-space-explore`?**

In the Claude for Manufacturing plugin, the `design-space-explore` skill generates CAD (computer-aided design) variants. It needs a live CAD connection and has no fallback, so a shop's CAD system decides whether the skill is available.

**The shop runs Autodesk Fusion on the desktop.** The skill is within reach. Fusion's address is already set in the plugin's `.mcp.json`, but one action is still needed. In the Fusion desktop app, go to *Preferences → General → API* and enable **Fusion MCP Server**. This Model Context Protocol (MCP) server runs locally on the user's machine and needs Fusion open with a document. A user who changed the port from 27182 must set `FUSION_MCP_PORT`.

**The shop runs SolidWorks, Creo, NX or Inventor.** The plugin's README says that no MCP exists for these four systems, so a shop running one of them has no path to this skill.

**The shop runs some other CAD system.** The live connection can also be a CAD system connected through the `custom-connector` skill. When the user names the system, `custom-connector` works out the best available path and writes either the setup steps or an export specification for the IT team. Until it is connected, a different CAD system reaches the plugin as a scheduled export into a folder, and an export is not the live connection that `design-space-explore` requires.

**In every case**, the partner skill `trade-study-report` remains usable. Its input is a variant manifest, which a person can fill in by hand.